**Getting the request path inside middleware**

*I'm writing middleware for the Anthropic Python SDK and want to know which path a request is going to. Is there an attribute for that? While I'm upgrading, what else small came in that version?*

Use `APIRequest.path`, which version 2.18.0 (2026-12-07) added for middleware. That release carried several other additions. Organization skills analytics gained `plugin_id`. Listing workspaces gained a `user_profile_ids` filter. Workspaces gained the `storage_capacity_reached` error code. The eligibility list methods, which the same version introduced on the beta user profiles resource, received typed errors. Middleware that reads `APIRequest.path` needs 2.18.0 or later of the Python SDK.